Writing a new skill for his firm's privacy workflows, a developer plans to have it consult a list of recent legal changes. He asks what the skill should do if nobody has refreshed that list in months.

The Privacy Currency Watch (`references/currency-watch.md`) in the privacy-legal plugin of Anthropic's claude-for-legal repository spells it out. A skill that reads the file checks the last-verified date first. If the file is stale, meaning that date is more than 90 days old, the skill is to say: "The currency watch was last verified [date] — [N] months ago. I'm using it as a checklist of areas to search, not as a source of current status." The wording tells the reader how old the information is, and it limits an outdated file to suggesting where to look.